Every time a veterinary clinic's developer adjusts the appointment-reminder assistant, he makes a fresh copy and names it something like "reminders-final-3". The clinic now has nine copies, nobody remembers which ones came first, and the retired ones still clutter the list.

Claude Managed Agents gives an agent a lifecycle that replaces this habit. It covers four operations: create, update, list-versions and archive. He creates the reminder agent once. When its behavior needs adjusting, he updates that same agent rather than duplicating it. To look back over its history, he lists its versions. The eight leftover copies can be archived.

The parameters for each of the four operations are described in the Agent Setup documentation for Claude Managed Agents, found on platform.claude.com under `https://platform.claude.com/docs/en/managed-agents/`.